Migration of an MCP tunnel in Claude Enterprise means moving the tunnel to the current release. It is needed in two cases: the tunnel doesn't run one of the supported releases, or it needs a later release than it has. No single procedure fits every tunnel. The steps depend on what the tunnel runs today, and following the wrong ones can cut the tunnel off. An administrator finds the starting point on the tunnel's own page in claude.ai, under **Organization settings > Tunnels**.